**Any Claude user** is a choice under **Who can link**, the audience setting on the **Settings** tab of a Sign in with Claude OAuth app (beta) in the Claude Console. It opens an app that was limited to your organization's members to other people. Two conditions apply. Anthropic must have approved the app already, and the app's homepage must be on a proven domain, meaning one that you've shown you control. An app without that approval gets **Test users only** as its available option.